**Q: Where do I see how many tokens context editing cleared? I've been through every block in `resp.Content` in C# and found nothing.**

That information isn't in `Content`. For Claude's context editing beta, the Anthropic C# SDK places the metadata on a separate field, `BetaMessage.ContextManagement`. The field is nullable, so check it first, then loop over `AppliedEdits` and read `ClearedInputTokens` on each edit:

```csharp
if (resp.ContextManagement is { } ctx)
{
    foreach (var edit in ctx.AppliedEdits)
        Console.WriteLine($"cleared {edit.ClearedInputTokens} tokens");
}
```

Here `resp` is the `BetaMessage` returned by `client.Beta.Messages.Create`. The pattern `is { } ctx` matches only a non-null value and binds it to `ctx`, so the loop is skipped when the field is null.